A session's usage totals in Claude Managed Agents (beta) can include tokens from a model other than the one the agent runs on. When the agent has an advisor, a model that the primary thread consults for strategic guidance, those tokens come from advisor consultations, and the advisor thread's own usage shows them too. They are charged at the advisor model's rates, and a session budget is drawn down for them at that model's list price.